**I'm reviewing what the Fireflies connector lets Claude change. What are the tools for modifying meetings, and which ones handle transcripts brought in from elsewhere?**

For acting on meetings, the Fireflies connector in the Claude marketplace includes `fireflies_share_meeting`, `fireflies_revoke_meeting_access`, `fireflies_move_meeting`, `fireflies_update_meeting_privacy`, `fireflies_update_meeting_title` and `fireflies_create_soundbite`. These names line up with the actions that the listing describes: sharing a meeting, removing access, moving it to a channel, changing its privacy or title, and clipping a soundbite. The transcript tools include `fireflies_create_meeting_from_transcript`, `fireflies_add_transcript_part` and `fireflies_get_transcript_parts`, and the listing says that Claude can bring in a transcript from another app. Claude works within your existing Fireflies permissions, and some tools depend on your Fireflies plan.